**Q: I want a nightly scheduled task that runs in the cloud and tidies files on my laptop. We're on Claude Enterprise with CMEK. Will that work?**

The laptop part won't. A cloud run of a scheduled task uses a member's computer through the Computer access setting, and under customer-managed encryption keys (CMEK) that setting is off and can't be turned on. The cloud runs also produce no OpenTelemetry export, because export from Cowork sessions in the cloud is off as well.

Scheduled tasks in the unified Claude experience, which brings chat and Cowork together, are still covered by your key. It encrypts each task's name, its instructions, and the content of its runs.